A workspace policy enforces Anthropic Human Review settings across an organization's new workspaces on Claude Platform. Anthropic Human Review is the process in which a small team of approved Anthropic reviewers can review what automated safety monitoring finds. The policy is set on the organization's Data retention page, at platform.claude.com/data-controls/retention.